**Who needed to know what: Claude Platform releases of May 2026, sorted by role**

**AWS administrators.** On May 29, 2026, three Claude Managed Agents capabilities reached Claude Platform on AWS: webhooks, multiagent orchestration and self-hosted sandboxes, which move tool execution out of Anthropic's infrastructure. Permissions changed with them. New IAM actions were added, together with the `AnthropicSelfHostedEnvironmentAccess` managed policy.

**Developers building finance tools.** The web search tool on the Claude API began returning richer SEC filing data on May 18, 2026. That made it easier to rest an answer on primary sources with citations. The use cases named were financial research agents, earnings analysis and due-diligence workflows.

**Engineers maintaining agents on the API.** Anyone planning to move an agent to Claude Opus 4.8 had to know whether its features would follow. Three did so on the model's launch day, May 28, 2026: computer use, task budgets and the advisor tool.

**Claude Code users.** Two updates on May 28, 2026 concerned longer pieces of work. Workflows let a user define a multistep agentic plan and run it, and it shipped as a research preview. Auto mode, meant for long-running tasks, was made available to more users.

| Role | Date | Change |
|---|---|---|
| Finance developer | May 18, 2026 | Richer SEC filing data in web search |
| API engineer | May 28, 2026 | Three features supported Claude Opus 4.8 |
| Claude Code user | May 28, 2026 | Workflows preview, wider Auto mode |
| AWS administrator | May 29, 2026 | Managed Agents features, new IAM actions and policy |